On typography and color, the frontend-design skill gives Claude specific directions. It says to avoid generic fonts like Arial and Inter, to pair a distinctive display font with a refined body font, and to use CSS variables for consistency. It also takes a position on palettes, holding that dominant colors with sharp accents outperform timid, evenly distributed ones. The skill, a SKILL.md file of custom instructions for building frontend interfaces, appears as an example in Anthropic's November 19, 2025 article on creating Skills.